**Remote Control credentials**

Remote Control, the Claude Code feature that connects the web interface to a Claude Code process on the user's local machine, relies on multiple credentials for its connection. They are short-lived and narrowly scoped. Each one is limited to a specific purpose, and each expires independently of the others. The design limits the blast radius, meaning the extent of possible damage, of any single compromised credential.